**Preserving a user's Claude Desktop history**

To preserve someone's Claude Desktop conversations in a Claude for Government deployment, make a backup of that user's data from the device where it is stored. A backup is the method because users remain free to delete their own history, and administrators have no switch to prevent it. The feature that reviewers often ask for by name, a legal hold, does not exist in the Claude for Government admin portal. This answer concerns the desktop app and not records from the web app.